The team behind a travel itinerary planner is moving its C# streaming calls from `client.Messages` to `client.Beta.Messages`. Their existing code shows the itinerary as it is written and gathers the events so the full reply is available at the end. They need to know whether the helper that does the gathering carries over.

In the Claude API C# SDK, that helper is an aggregator: an object that collects stream events as they are read so that the SDK can build the final message. Which class to use depends on where the stream comes from. Streams from `client.Messages` pair with `MessageContentAggregator`. Streams from the beta namespace, `client.Beta.Messages`, pair with `BetaMessageContentAggregator`.

The planner's developers therefore swap `MessageContentAggregator` for `BetaMessageContentAggregator` on each call they move to `client.Beta.Messages`, and leave it unchanged on calls that stay on `client.Messages`.